`history.json` tracks a skill's version progression in the Improve mode of skill-creator, a plugin in Anthropic's anthropics/claude-plugins-official repository. It is located at the workspace root. Its top-level fields are `started_at`, an ISO timestamp of when improvement started; `skill_name`, the skill being improved; `current_best`, the version identifier of the best performer; and `iterations`, the list of versions. The first three fields in the schema's example read:

```json
"started_at": "2026-01-15T10:30:00Z",
"skill_name": "pdf",
"current_best": "v2"
```